A subtitle-localization studio uses more than one Claude model and wants its spending table split by model and by inference geography. The developer tried asking the cost report to group on the model directly, copying the pattern from a token report, and was unsure whether that was the right route.

On `/v1/organizations/cost_report`, the legacy Cost API endpoint for Claude Console organizations, costs can be grouped by workspace (`workspace_id`) or by `description`. The second is the one this studio needs: with `group_by[]=description`, responses include parsed fields such as `model` and `inference_geo`, so no home-made text parsing is required.

```bash
curl "https://api.anthropic.com/v1/organizations/cost_report?\
starting_at=2025-01-01T00:00:00Z&\
ending_at=2025-01-31T00:00:00Z&\
group_by[]=description" \
  -H "anthropic-version: 2026-10-21" \
  -H "x-api-key: $ANTHROPIC_ADMIN_KEY"
```